**The S&P Global plugin for Claude is just one connector with nothing else bundled, right?**

No, the plugin bundles more than the connector. The S&P Global plugin in the Claude Marketplace includes one connector, named Spglobal, which connects to kfinance.kensho.com, and it also includes three skills. The first, `earnings-preview-single`, generates an equity research earnings preview for a single company. The second, `funding-digest`, generates a one-page PowerPoint slide on recent funding rounds and notable capital markets activity. The third, `tear-sheet`, generates company tear sheets from S&P Capital IQ data. So the full contents are the Spglobal connector plus those three skills.